**Q: We run lots of small services with queues between them rather than one big codebase. I gather the Playground plugin's code map covers that case as well?**

It does. The code-map template in Anthropic's Playground plugin, which describes interactive HTML diagrams of system architecture, names a microservices map among its example topics. That map shows services, queues, databases and API gateways. The template lists it separately from the codebase architecture explorer, which shows modules, imports and data flow. For a system like yours, the microservices example is the closer match, because queues and services are among its listed elements. For a view of how modules import one another, the codebase architecture explorer is the matching example.